An IT consultant bills several clients every month on retainer, drives to their offices, and logs her hours. Before connecting anything new to Claude, she wants to check that it covers all of this and more than one-off invoices.

The BillingMart plugin's listing in the Claude marketplace names the key features of its MCP server. According to that listing, they include creating draft invoices and estimates, finding clients, and reviewing invoice statuses and payment records. Her retainers fall under managing recurring billing, and her hours and driving fall under tracking time, expenses and mileage. The listing also includes access to accounts receivable (money owed to her), accounts payable (money she owes) and financial reports. Each part of her routine appears among the features BillingMart names.